The Post-hoc Analyzer agent in the skill-creator plugin explains why one skill won a blind comparison against another. Its process has eight steps:

1. Read the comparison result.
2. Read both skills.
3. Read both transcripts.
4. Analyze instruction following.
5. Identify winner strengths.
6. Identify loser weaknesses.
7. Generate improvement suggestions.
8. Write the analysis results, saving the structured analysis to `{output_path}`.